**One email address, two accounts**

Priya writes grant proposals with Claude every day and has started teaching herself programming. She wants to call Claude from a small script, and she was about to create a second email address because she assumed her usual one was already taken by her existing login.

She doesn't need to. Anthropic lets one person hold a Claude account and a Claude Console account together, and both can use the same email address. The Claude account is the one on a free, Pro, Max, Team, or Enterprise plan. The Claude Console account is the one that gives access to the Claude API, which is what her script needs.

Priya keeps her current Claude account and signs in to the Claude Console with the address she already uses. The two accounts share that email but operate independently.